Money is tight for Kwame, who founded a logistics startup last spring. He has heard that Amazon Web Services has credits for young companies, but he can't tell whether his qualifies, and he suspects there are other deals he is missing. The credits in question are AWS Activate credits, and the AWS Startup Advisor plugin in the Claude marketplace on claude.com addresses them. Its listing states that the plugin "answers your AWS Activate credits eligibility questions and finds startup offers you can use." The statement covers both halves of Kwame's problem: whether his company is eligible, and which other offers are open to it. He would ask those questions in his coding assistant, since the listing describes the plugin as placing an AWS Startups Solutions Architect there.